**Users who match no Claude apps gateway policy**

Every model in the catalog and no managed settings is what an authenticated developer receives when none of a Claude apps gateway's policies match them. A deny rule placed in a group policy has a related gap: it misses anyone whose token lacks that group. Both gaps close with one entry at the end of `managed.policies` in `gateway.yaml`, the `match: {}` catch-all, which supplies a default policy and should hold the deny rules intended for the whole organization.